A team that wants AI work to happen inside isolated pipeline jobs, with the resulting changes committed back through GitLab merge requests (MRs), can use the integration called Claude Code for GitLab CI/CD. GitLab CI/CD supplies the jobs, and Claude Code carries out the tasks in them. Because the integration is in beta at present, anyone adopting it should expect that features and functionality may still evolve.